An account manager opens the same page before every client call. Claude built it for him months ago, and it regularly pulls from his calendar and email to prepare him for meetings. He has noticed that he treats it as a piece of software, and he wonders why it should stay tucked inside a chat.

Anthropic gave the same reasoning when it announced "Install as app" on November 24, 2026. Artifacts, it said, started out as a work output to share, like a chart or a webpage. People now use them as tools for everyday work, such as a meeting prep page or a tracker for the orders that need to ship that day. Anthropic's view is that a tool relied on for work should open like other apps and remind the user when something needs attention. "Install as app" turns a Claude artifact into a Mac or Windows app.